**The `CLAUDE.md` on my worktree's branch differs from the one my main conversation loaded. Which one does a Claude Code subagent in that worktree follow?**

The main conversation's. A subagent running in its own worktree takes the instruction files it starts with from your main conversation, not from its worktree. Reading files in the worktree later doesn't necessarily change this. When the worktree is in the default location under `.claude/worktrees/`, the subagent doesn't load the `CLAUDE.md` file or the `.claude/rules/` directory at the worktree's root as it reads files there. That holds even if those files differ on the worktree's branch, so a branch-specific edit to the root `CLAUDE.md` in such a worktree won't be loaded as the subagent's instructions.